# How Claude Code connects through an LLM gateway

Some organizations place a proxy, called an LLM gateway, between Claude Code and the model provider. The organization runs this proxy and issues a gateway credential for it. As long as that credential is active, Claude Code uses it, and the developer's personal claude.ai login is not used.

Every gateway connection rests on two values. One is the gateway's base URL, which Claude Code reads from `ANTHROPIC_BASE_URL`. The other is the credential, which can be a key or token string, or a command that fetches one. These values reach a developer's machine by one of two routes.

**Distributed by an administrator.** The address and credential can be delivered through managed settings, through device management, or through an `apiKeyHelper`. Claude Code picks them up when it starts, so it is worth checking for an existing configuration before setting anything by hand.

**Configured by the developer.** When nothing was distributed, the developer asks the gateway team for the base URL and the credential and sets them in Claude Code.

Certain gateways need more than those two values. The additional configuration can include:

* a custom header
* a credential helper
* model discovery
* a provider-format base URL
* turning off traffic that goes outside the gateway path

These extras are conditional. A developer should set them in only two situations: an administrator has named them, or the network restricts egress (outbound traffic). In any other case, the setup consists of the base URL and the credential.